The prospect summary template, used by the prospect-intake skill in Anthropic's Claude for Financial Advisors plugin, ends with an italic note limiting what the document claims to be. The note reads: "This confirms what was received and reviewed. It is not an investment proposal, allocation recommendation, fee quote, or performance projection — those come separately once the full proposal is built."